To turn a Claude artifact, such as a team planner, into a desktop app with a separate window and icon, a user works from the artifact's own menu in Claude Desktop. The beta feature, which Anthropic's changelog described as rolling out on November 24, 2026, covers Mac and Windows. The menu entry to select is labeled "Install as app."